The owner of a photo studio pasted a payment-account key into her booking assistant by mistake. Its developer removed the key from the visible messages, added `"drop_block"` to the next Claude API request, saw it work, and considered the job finished.

The key may still be in the database. On models with preserved thinking, such as Claude Opus 5.5, `"drop_block"` leaves the `thinking` and `redacted_thinking` blocks in the application's stored history. Any of them can repeat the removed text, and there is no way to read or edit their contents to check.

Purging a secret, personal data, or injected text therefore means deleting those blocks yourself: every one after the first place the text showed up. Claude loses that reasoning, and the booking conversation goes on without it.